Dmitri runs operations for a small startup, and his Claude Code plugin's script has to change a saved setting without risking a damaged file. The parsing reference in the plugin-settings skill of Anthropic's plugin-dev toolkit states a rule for updating `.claude/plugin-name.local.md`: "Always use temp file + atomic move to prevent corruption." The script writes the edited content to a separate temporary file and then swaps that file into place.

```bash
FILE=".claude/my-plugin.local.md"
NEW_VALUE="updated_value"

TEMP_FILE="${FILE}.tmp.$$"
sed "s/^field_name: .*/field_name: $NEW_VALUE/" "$FILE" > "$TEMP_FILE"
mv "$TEMP_FILE" "$FILE"
```

The first step names the temp file after the original. Next, `sed` rewrites the line beginning with `field_name:` and sends the full result to the temp file. Finally, `mv` performs the atomic replace. Dmitri substitutes his own field name and value and keeps the three steps in this order.